**Looking Up, Changing and Analyzing: A Comparison of Tools in the Sentry Connector for Claude**

The tools of the Sentry connector for Claude, as named in its Claude marketplace listing, can be sorted into three groups according to what their names say they do.

| Group | Count | Tools |
|---|---|---|
| Lookup | 12 | `find_organizations`, `find_teams`, `find_projects`, `find_issues`, `find_releases`, `find_tags`, `find_errors`, `find_transactions`, `find_dsns`, `whoami`, `get_issue_details`, `get_event_attachment` |
| Create or update | 5 | `create_team`, `create_project`, `create_dsn`, `update_project`, `update_issue` |
| Analysis and documentation | 3 | `analyze_issue_with_seer`, `search_docs`, `get_doc` |

Lookup is the largest group. Nine of its twelve tools share the `find_` prefix and cover organizations, teams, projects, issues, releases, tags, errors, transactions and DSNs. The other three are `whoami` and two `get_` tools, one for issue details and one for an event attachment.

The second group makes changes in Sentry. Three tools create something, namely a team, a project or a DSN, and two update something, namely a project or an issue. Projects are the one kind of object with a find, a create and an update tool. Teams and DSNs each have find and create tools, while issues have find and update tools.

The third group is the smallest. One tool, `analyze_issue_with_seer`, analyzes an issue with Seer, which the listing ties to root cause analysis. The remaining pair, `search_docs` and `get_doc`, deals with documentation.